**Q: The Bitdefender connector for Claude just checks links, right?**

No, link checking is one of five items. The listing for the Bitdefender connector in the Claude marketplace on claude.com names a Link Checker, a phone number checker (shown on the page as "Phone Number"), a Password Generator, a Digital Footprint Checker and Product Recommendations. All five belong to what the listing calls a collection of free tools. The listing says the collection helps users avoid malware, phishing attempts and counterfeit websites.